An iPad app for sight-reading practice asks Claude to explain tricky passages, and its developer has been hunting through Xcode for where to write device-verification code so the app can ship without an API key. No such code is needed. App Attest, which proves that an installation is a genuine, unmodified build, is configured in Claude for Foundation Models, Anthropic's Swift package for Apple Foundation Models.

The developer adds the **App Attest** capability under **Signing & Capabilities**, creates an app integration in the Claude Console (admin role required), and passes its `clid_...` client ID to `.appAttest(clientID:)`. The package then attests the device and renews the 1-hour tokens automatically.

The package is in beta, requires the OS 27 betas, and its APIs might change. Requests must go to `api.anthropic.com`. App Attest needs a physical device with a Secure Enclave, so Simulator development uses an API key.